Following a Zoom meeting through its life takes five webhook events, as listed by the partner-built Zoom plugin for Claude in its webhooks reference (GitHub repository anthropics/knowledge-work-plugins). Creation is signaled by `meeting.created`, a change by `meeting.updated` and removal by `meeting.deleted`. When the meeting begins Zoom sends `meeting.started`, and when it finishes Zoom sends `meeting.ended`.